**Passing `--base-url` has no effect now that `ant` runs against Claude Platform on AWS. Bug?**

That is expected behavior. With Claude Platform on AWS (`ant` 1.42.0 or later), Anthropic's `ant` CLI sends commands to the AWS gateway and uses neither `--base-url` nor `ANTHROPIC_BASE_URL`. The gateway URL has its own override, either the `--aws-base-url` flag or an environment variable:

```sh
export ANTHROPIC_AWS_BASE_URL="<gateway URL>"
```

Update any script that relied on the general host override to use one of those two. One subcommand stands apart: `ant beta:worker` doesn't read the Claude Platform on AWS settings, so your AWS region, workspace ID and gateway override have no effect on it.